**I tried to drop a `team` label from my agent by resending `metadata` without it. After the update it was still there. How do I actually get rid of it?**

Send the key with a null value. Claude Managed Agents (beta) merges an agent's `metadata` key by key during an update, so leaving a key out preserves it. The three cases are: a key you provide is added or updated, a key you omit stays as stored, and a key set to `null` is deleted.

With the Python SDK, `None` is the null value:

```python
updated_agent = client.beta.agents.update(
    agent.id,
    metadata={"team": None},
)
```

Only `team` is removed, and all other metadata keys remain on the agent.